A connection to kfinance.kensho.com is provided in Claude by the Spglobal connector. It comes packaged with three skills named `earnings-preview-single`, `funding-digest` and `tear-sheet`. Together, the one connector and the three skills make up what is included in the S&P Global plugin listed in the Claude Marketplace.